**Q: I load the Zoom Meeting SDK from the CDN and get `ZoomMtgEmbedded is undefined`. Am I right that the CDN just doesn't give you that object and I need npm?**

That's correct. According to the troubleshooting guide in the partner-built Zoom plugin, in Anthropic's `knowledge-work-plugins` repository, this error in the Meeting SDK for web comes from using the CDN while calling the Component View API. Component View and Client View are the two web views that the guide distinguishes. The CDN provides `ZoomMtg`, not `ZoomMtgEmbedded`. To get `ZoomMtgEmbedded`, use npm instead of the CDN.